**Q: Am I right that the valuation task in the initiating-coverage skill adds to my existing Excel model and doesn't create a second workbook?**

Yes. Task 3 (Valuation Analysis) of the initiating-coverage skill in Anthropic's financial-services repository extends the workbook that Task 2 (Financial Modeling) created, `[Company]_Financial_Model_[Date].xlsx`. Four tabs are added: a DCF (discounted cash flow) tab with calculations, a sensitivity analysis tab, a comparable companies tab and a valuation summary tab. The only new file is the written analysis, a markdown document named `[Company]_Valuation_Analysis_[Date].md`. One markdown file and four tabs make up the whole delivery, because the skill forbids completion summaries and extra documents.